A game studio's bug-triage agent logs its normal Claude API turns but skips the background call that produces history summaries. When thinking in retained turns stops verifying, the developer cannot tell whether the summarizing call was built wrongly.

Adding that call to the capture lets `prefix_diff.py`, a script that compares captured requests, examine it. The call is an on-demand compaction request (beta `compact-2026-09-04`), which returns a signed `compaction` block; the adopting request is the first to put that block at the front. With the compaction request captured, the script makes three checks:

- The compaction request's `system` and `tools` are checked against the conversation's.
- The adopting request's `system` and `tools` are compared with the compaction request's.
- The range dropped from the history is checked to be the messages that the compaction request carried.